Sprint or iteration planning, in the stakeholder-update skill of Anthropic's product-management plugin, is the meeting where a team commits to work for the next sprint and aligns on priorities and scope. It runs in five steps. Review looks at what shipped last sprint, what carried over and what was cut. Priorities identifies the most important things to accomplish. Capacity estimates how much the team can take on, accounting for PTO (paid time off), on-call and meetings. Commitment selects backlog items that fit capacity and priorities. Dependencies flags any cross-team or external dependencies.